An event-planning agent on Claude Sonnet 5.5 hits two things at once. The organizer types a new guest count mid-task, and the code running the tool loop decides a progress reminder is due. The developer's draft joins both strings into one block before sending.

Keep them apart. Claude Sonnet 5.5 is trained to resist indirect prompt injection, malicious instructions that arrive through tool results and similar content, and it sometimes treats a real user message as one. To avoid that misread, a harness notice and the user's words must never share a block. On the Claude API, the organizer's words go in a text block after the last `tool_result`, inside the user message carrying the tool results. The reminder follows in its own mid-conversation system message, placed after the user's words.